Two auction lots sit in separate pages of a used-car bidding assistant, and its developer needs to know how Claude can tell where the last action landed.

In the browser use tool (`browser_toolset_20260801`), the answer is the Tab Context footer. The Claude API builds it from the `browser_state` block, the tab inventory your application returns, and appends it to the result's text:

```text
Tab Context:
- Executed on tab_id: tab-1
- Available tabs:
  • tab_id tab-1: "Documentation" (https://example.com/docs)
  • tab_id tab-2: "Pricing" (https://example.com/pricing)
```

`Executed on` shows the `tab_id` that the call passed as input. When the call passed none, it shows the active tab. So an action that Claude aimed at `tab-2` is labeled `tab-2` even while `tab-1` is active. Each tab line gives the identifier, quoted title and URL. Unlike `list_tabs` output, these lines never carry a `(current)` marker.